Sketching the design of a translation feature for a cruise line's onboard activity app, an architect writes "how do we log in to Claude?" on the whiteboard and finds that teammates suggest three different answers.

All three are valid for Claude in Amazon Bedrock, and security requirements decide among them:

- A **Bedrock service role** with AWS-managed keys is the recommended path, giving the most secure, long-lived access.
- **IAM assumed roles** give identity-federated access through a corporate identity provider, with sessions capped at 12 hours.
- **Bearer tokens**, which AWS calls Amazon Bedrock API keys, skip request signing and are the least preferred, for software that can't sign requests.

An always-running translation backend matches the service role. Staff who sign in through the company's identity provider match assumed roles. A token comes in only if some component is unable to sign.